Claude Fable 5.1, a frontier-tier model on the Claude Platform, owes most of its saving in Anthropic's SWE-bench Pro upgrade comparison to a lower price for cache reads, the prompt tokens served from the prompt cache. The Opus family shows a related pattern. Token prices for Claude Opus 5.5 sit below those of Claude Opus 5, and the cache-read price fell the most. Each model has its own cache-read price.